**The prompt cache when thinking is in use**

The prompt cache on the Claude API can be invalidated while Claude's thinking is in use. Claude Platform documents the causes alongside thinking's context rules, which also cover how thinking counts against the context window and which earlier thinking blocks each model keeps. Extended thinking is a separate case to remember: it has caching rules of its own, documented with its budget rules, model support, interleaving and turn structure.